# Prompt review: asking Claude for budget scenarios

A colleague plans to send this draft in a chat in the Claude app:

> Chart our budget if we lose the grant, if we stay flat, and if we grow.

**Comment 1: ask for a comparison.** The draft never says how the scenarios relate. The phrases that yield a single comparison view instead of three separate charts are "side by side" and a toggle "between dollars and percentages."

**Comment 2: state the decision.** A few words such as "board call in an hour" signal to Claude that the aim is a quick look at the shape of each future. They make clear that nobody is asking for a model to pass to the finance team.

**Comment 3: name fixed costs.** If you know that a category cannot easily move, say so. A remark like "ops is mostly rent" leads Claude to keep that line steady in every scenario.

**Comment 4: include the numbers.** The draft gives no total, no split and no size for the grant.

This prompt supplies the figures, the comparison wording and the click behavior:

> We might lose our $400K federal grant next year. Current budget is about $2.1M: Roughly 60% programs, 25% ops, 15% fundraising. Show me three scenarios side by side: We lose the grant, we stay flat, it grows a bit. I want to flip between dollars and percentages, and if I click a scenario give me the one-line version of what it actually means.

To cover comments 2 and 3 as well, append a line such as "Board call in an hour, and ops is mostly rent," provided that both statements describe your situation.